The only machine learning engineer at an agricultural startup faces three chores on Domino this week: begin a new project, publish a model for other software to call, and find out why a job failed.

The Domino Data Lab plugin for Claude includes three specialized agents, one for each chore. The domino-setup agent sets up new projects, environments, and configurations, including experiment tracking and GenAI tracing. The domino-deploy agent deploys applications, models, and endpoints, such as React/Streamlit/Dash apps and model APIs, and configures deployments. The domino-debug agent handles app deployment problems, job failures, environment build errors, and connectivity issues. Each agent's description says "Use PROACTIVELY" for its tasks. His new project falls to domino-setup, the model API to domino-deploy, and the failed job to domino-debug. The plugin is listed at claude.com/marketplace/plugins/dominodatalab.